# Troubleshooting: a 400 error on a Messages API request with thinking off

**Symptom.** A call to `/v1/messages` sets `thinking.type` to `disabled` or `between_tools`, the two values that stop Claude from reasoning before it answers, and the Claude API responds with status 400.

Work through these causes in order.

**Cause 1: the model doesn't accept that value.** Each Claude model takes one of the two values or neither. Look the model up in the Models API and inspect `capabilities.thinking.types`. Any value marked `supported: false` there is rejected with a 400. Doing this lookup ahead of the request avoids the failure.

**Cause 2: the request uses thinking block clearing.** This feature conflicts with thinking off, and the pair produces a 400 error. Drop the clearing, or leave thinking on.

**Cause 3: the request includes `block_binding`.** That field belongs to preserved thinking, and it too returns a 400 whenever thinking is off. Remove the field or keep thinking enabled.

**Cause 4: a HIPAA-enabled organization asked for thinking titles.** This cause is independent of the `thinking.type` value. Thinking titles are not HIPAA eligible, so a HIPAA-enabled organization gets a 400 on a request carrying the `thinking-display-titles-2026-12-01` beta header. Take the header out. Turning off thinking is itself HIPAA eligible, so the setting can stay.

**If the error began after a model switch.** Code that turns thinking off breaks when pointed at a model that always thinks, such as Claude Sonnet 5.6. Replace the setting with `low` effort, which works on models that always think as well as on those that allow thinking off.